**`analytics().summaries()` and `analytics().users()`**

`client.organization().analytics().summaries().list(SummaryListParams)` is the Anthropic Rust SDK call for `GET /v1/organizations/analytics/summaries`. Awaiting it returns `Page<AnalyticsSingleDayActivitySummary>`. Its sibling, `client.organization().analytics().users().list(UserListParams)`, calls `GET /v1/organizations/analytics/users` and returns `Page<AnalyticsUserActivity>`. The two methods share the name `list` but differ in parameter type, endpoint and item type.

```rust
// summary_params: SummaryListParams
client.organization().analytics().summaries().list(summary_params).await;

// user_params: UserListParams
client.organization().analytics().users().list(user_params).await;
```